**Q: Am I right that AIG's underwriting tool goes back as far as Claude 2.0?**

Yes. AIG collaborated with Anthropic to create Underwriting by AIG Assist, and Anthropic's case study on AIG says the work began with the Claude 2.0 model. The collaboration involved building workflows in insurance, a highly regulated industry. AIG's intent for the tool was to process and analyze data from every submission it receives in the lines of business where Underwriting by AIG Assist is deployed. That goal is scoped to those lines, so it does not describe every submission across the whole company.